**Can Claude quiz my intuition?**

*Q: Okay, I've dragged points around for a while and I think I get outliers now, but I might be fooling myself. How would I check?*

Ask Claude to turn the interactive canvas in your Claude.ai chat into a prediction test. Claude generates test scatters, you say what you expect to happen before you drag anything, and Claude tells you whether your instinct was right. A prompt for it:

```
Give me a few test patterns — show me a scatter and ask me to predict what one outlier will do before I drag it.
```

The order matters here: your prediction comes first, and the dragging comes after.